**Q: While dumping the input to my `PermissionRequest` hook in Claude Code, I noticed something called `permission_suggestions` on some requests. What's in there?**

It's an array of permission updates that Claude Code suggests for the request, such as adding an allow rule or changing the permission mode. The array is optional, so your hook should handle input without it. For a Bash call running `rm -rf node_modules`, an entry can look like this:

```json
{
  "type": "addRules",
  "rules": [{ "toolName": "Bash", "ruleContent": "rm -rf node_modules" }],
  "behavior": "allow",
  "destination": "localSettings"
}
```

This entry suggests an allow rule for that command, with `localSettings` as the destination. The entries share their format with the `updatedPermissions` output field, so a hook that allows the request can return one as is.